A property-management platform has a maintenance job that edits its agent notification endpoints without trouble. When the job tries to replace the secret used to sign those notifications, it is denied.

Claude Platform on AWS treats that step as its own permission. Webhooks for Claude Managed Agents map to these AWS IAM actions:

| Route | Action |
| --- | --- |
| `GET /v1/webhooks` | `ListWebhooks` |
| `GET /v1/webhooks/{id}` | `GetWebhook` |
| `POST /v1/webhooks` | `CreateWebhook` |
| `POST /v1/webhooks/{id}` | `UpdateWebhook` |
| `DELETE /v1/webhooks/{id}` | `DeleteWebhook` |
| `POST /v1/webhooks/{id}/regenerate_signing_secret` | `RotateWebhookSecret` |

`UpdateWebhook` does not cover regenerating the signing secret. The developer adds `aws-external-anthropic:RotateWebhookSecret` to the job's policy. The action name begins with `Rotate`, although the route's last segment begins with `regenerate`.